A pass, in a measured latency search for a Claude API workload, runs a set of configurations (combinations of model, effort and thinking) over the same tasks, interleaved. The baseline, which is the current setup, is always one of the configurations in the pass. A full pass is one that covers the whole eval, less any tasks that were set aside.